Practitioners who serve multiple clients can keep the context of each client or engagement apart from all the others when using the Privacy Legal plugin from the Claude marketplace. The plugin does this with matter workspaces, on which five operations are available: create, list, switch, close, and detach (practice-level). The component responsible for these operations is called matter-workspace.